**Decision guide: choosing expiry values for an EFS bucket**

The Terraform setup for an Enterprise Frontier Safeguards (EFS) Amazon S3 bucket on Claude Platform has two expiry variables.

| Variable | Default | Allowed whole numbers | Who picks a change |
|---|---|---|---|
| `transcripts_expiry_days` | 28 | 1 to 28 | Anthropic gives the number |
| `review_expiry_days` | 2555 (about 7 years) | 1 to 9999 | You |

**Should I change the transcript value?** Leave it at 28 unless Anthropic gives you a different number. An expired transcript turns into a noncurrent version, meaning an earlier version kept in the versioned bucket, and that version expires 3 days later.

**What does the review value cover?** Review files are cases, summaries, notices and your own responses. The count starts when a file is written or replaced. Summaries follow whichever of the two variables is shorter.

**How low can I safely go?** Ask Anthropic for the time allowed to respond to a case and add at least 8 days. Expiry does not wait for a review to finish.

**Is lowering it later harmless?** No. The new number applies to files already stored, so it can expire older files and remove earlier versions.

**Does expiry remove a file at once?** A review file that expires, is replaced or is deleted remains as a noncurrent version for the same number of days again, capped at 3 days for a summary. This keeps a case's earlier versions readable. Immediate removal requires deleting every version.

To change the value, apply again with `-var "review_expiry_days=<days>"`, keeping the region and all other values the same. The role names carry 20 characters derived from `organization_id`, `user_profile_id` and `bucket_name`, so the apply stops if either id differs. Forcing it replaces the roles, and after "Test setup" has passed, Anthropic then loses access to the bucket.